A developer building a tabletop-campaign planner already has the Claude API summarizing long sessions through compaction, enabled with the `compact-2026-09-04` beta header. He now wants to control what happens when earlier reasoning no longer matches the conversation, and wonders whether that one header is enough.

It is not. The control is `thinking.block_binding.prefix_mismatch_behavior`, which governs thinking blocks that fail the prefix check on preserved-thinking models such as Claude Fable 5.1. It requires its own beta header, `thinking-binding-controls-2026-08-01`, sent alongside the compaction one. In the Python SDK both go in `betas`:

```python
response = client.beta.messages.create(
    model="claude-fable-5-1",
    max_tokens=8192,
    betas=["compact-2026-09-04", "thinking-binding-controls-2026-08-01"],
    thinking={
        "type": "adaptive",
        "block_binding": {"prefix_mismatch_behavior": "error"},
    },
    messages=history,
)
```

With `"error"`, a block that fails the check turns the request into a 400. The value `"drop_block"` lets the request succeed and lists the dropped blocks in `input_transformations`.